After a quarter's results, a financial modeler changes two assumptions in a discounted cash flow (DCF) model, and the reviewer wants to see which inputs moved and what happened to fair value. The earnings-analysis skill in the earnings-reviewer plugin (Anthropic's financial-services repository) handles this on pages 8-10 of its earnings update report, titled Valuation & Estimates. Those pages open with a 1-2 page Updated Valuation, whose DCF block follows this form:

```
Updated DCF inputs based on Q[X] results:
- Revenue growth FY24E: X.X% → X.X% (raised/lowered)
- EBIT margin FY24E: XX.X% → XX.X%
- Terminal growth: X.X% (unchanged)
- WACC: X.X% (unchanged)

Updated DCF fair value: $XXX (prior: $XXX)
```

Revenue growth and EBIT margin appear old to new. Terminal growth and WACC, the weighted average cost of capital, are marked unchanged in the template. The new fair value sits beside the prior one.